**Q: I'm running the example MCP client from the Claude Academy course "Claude with Amazon Bedrock". How do I find and run the server's prompts from it?**

Type a forward slash. The example client in that course responds by listing the prompts available on the MCP (Model Context Protocol) server as commands. One of them is `/format`, which rewrites the contents of a document in Markdown format.

After you select `/format`, the client asks you to choose from the available documents. Your choice supplies the document ID that gets interpolated into the prompt before it goes to Claude. The slash menu described here is how this course's example client presents prompts, so you don't have to remember prompt names or document IDs to try the feature.